**Does holding a parent-organization key let `axt-verify events FILE` check all our child organizations in one pass?**

No. The command verifies against a single organization's Access Transparency transparency log (beta), and any event whose `organization_uuid` differs from the `--org` value fails with exit status `1`. Given an export spanning several children, every other organization's event fails. Split the export by organization, then verify each part separately:

```bash
axt-verify --org "$CHILD_A_UUID" events child-a-export
axt-verify --org "$CHILD_B_UUID" events child-b-export
```

Take each child's UUID from the Claude Console, not from the responses you are verifying. Splitting by activity type is unnecessary, because rows that are not Access Transparency types are skipped instead of failed.